**Can I let my coding assistant tack `--yes`, `--force` and `--prune` onto `ant apply` so that Claude Managed Agents setup stops interrupting me?**

Those flags are your decisions, so the assistant shouldn't add them unprompted. It should start with a preview, which prints the full plan with every field and changes nothing:

```sh
ant apply --dry-run -v agents/<name>.md environments/<name>.yaml
```

In a shell without a terminal, such as a coding agent's, plain `ant apply` prints the plan and exits. It applies only with `--yes`, which stands for your approval, so the assistant adds it once you have seen the dry-run plan and said go ahead. If the plan would create or change anything the assistant did not write, or a file it did not write sits at a path it needs, it should stop and ask you. `--force` and `--prune` also need your decision.